The AWS CLI is the tool to choose when a company has many AWS accounts to set up for offering zero data retention (ZDR) to its customers on Amazon Bedrock. Access is requested one time for each account; regions don't multiply that count. A later task scales differently: checking your models and setting the retention mode is done in each AWS region that you use, and only in the accounts that have ZDR.